**Is `apiUsage` from `getContextUsage()` the total tokens my session has used so far? I planned to display it as a cumulative counter in my TypeScript Agent SDK app.**

It isn't cumulative. The `apiUsage` field holds the usage from the latest API response only, so it won't work as a running total for the session. It contains four numbers: `input_tokens`, `output_tokens`, `cache_creation_input_tokens` and `cache_read_input_tokens`. The field's type also allows `null`, so guard against that before reading from it.

```typescript
// q is the Query object that query() returned
const usage = await q.getContextUsage();
if (usage.apiUsage !== null) {
  console.log(usage.apiUsage.input_tokens, usage.apiUsage.output_tokens);
}
```